**`initialize()` and the automatic profile-grant refresh in srt on Windows**

In Anthropic Sandbox Runtime (Windows, alpha), `initialize()` re-runs the profile read grant before the session starts when a release has narrowed the readable list and the grant was made with an older list on the same profile, or when the grant's own run was cut short. It runs as the user, without a prompt. Entries that left the list are removed, along with what they handed down beneath them and any empty directories the grant created for them. A widened list, another profile's grant, a removal cut short, or a record newer than the release instead rejects with `profile_grant_outdated`.